A `page` cursor on the Claude API's beta List Workspaces For Service Account endpoint is an opaque value taken from an earlier response's `next_page` field, and it has to match an active membership. It stops matching in three situations: the membership is removed, the workspace is deleted, or the service account is archived. After any of these, `GET /v1/organizations/service_accounts/{service_account_id}/workspaces` answers the cursor with a 400 invalid-request error, and pagination must restart from the first page.